**Q: Customers on flaky networks report holes in their Claude Managed Agents transcripts, yet our logs show no errors. We do reconnect automatically. Where are the events going?**

They were emitted while the connection was down, and your new stream never delivered them. The session stream uses SSE (server-sent events), which has no replay. Re-opening it starts from "now", so everything emitted in between is missed silently.

On each reconnect, fetch the full event history with `events.list()` before consuming the live stream. History fills the hole. Because an event can then reach you from both the history and the stream, keep a set of event IDs and pass each ID to your handler only once as the live stream catches up.